On a napkin, a food truck owner named Luis has drawn the layout he wants for a menu flyer: a chili pepper in one corner, the truck's name across the top and a scannable code near the bottom. He has no formal design files, only the drawing and a look in mind.

That is enough to start with Claude. Claude can turn ideas, handwritten sketches or brand documents into custom brand assets and QR codes, and it captures a preferred style across formats. Luis photographs the napkin, uploads the picture and describes what he needs: the flyer, a matching business card and a QR code to his website. Claude reads images, so the sketch works as a design reference. To have Claude match an exact existing visual identity, Luis would also upload brand or style guidelines.